**If my deployment has a $2 budget and starts ten sessions, is the limit $2 or $20?**

I had assumed the sessions all draw from one total.

**Answer:** Each session gets its own $2 cap, so ten sessions add up to $20 of caps. In Claude Managed Agents (beta), a deployment budget is the same kind of cap as a session budget, priced at public list prices and applied separately to every session the deployment starts. It is not a running total for the deployment.

Budget amounts are whole US cents in a string, so $2 is written `"200"`. Each session can also slightly pass its cap: at the limit the session pauses, but requests in progress can complete and their tool calls still run.